**Q: Did OpusClip see its proactive agents as a way to test whether these workflows work at all?**

No. According to Franz-Josef Schrepf, Head of Enterprise Revenue and Partnerships at OpusClip, that testing was already done. Speaking about the team's plan for proactive agents, he said: "We've already validated the workflows. Now we want them running continuously." The change he described concerns when the work happens. OpusClip's B2B revenue team had built its Claude Code workflows to run on demand, and it was building toward agents that flag risks and surface insights without waiting for a slash command or a scheduled report: a campaign-reply triage agent, a pre-call research agent and a CSM account-health watcher.